Minutes after signing in afresh, a consultant suspects that his notebook is still running under a key he exported months ago for another client. He is setting up the knowledge-wiki quickstart from anthropics/claude-quickstarts, whose `skill.md` warns about this case: do not set `ANTHROPIC_API_KEY` alongside a profile stored by `ant auth login`, because a stale exported key silently shadows the profile. The key comes first in the Anthropic SDK's credential chain, and the SDK uses the first credential it finds. A key set next to `ANTHROPIC_AUTH_TOKEN` wins as well, although in that case the SDK logs a warning and then uses the key. To see which credential source won, he runs the ant CLI's status command:

```bash
ant auth status
```